When Zoom's API refuses a request for being too frequent, how long should a scheduling service wait before trying again? Tomasz, who maintains booking software for fitness studios, needs a formula.

The Zoom plugin's distributed meeting fallback reference (in `anthropics/knowledge-work-plugins`) supplies a `backoff` helper. It implements exponential backoff with jitter: a delay that doubles with each attempt, plus a small random amount.

```ts
function backoff(attempt: number, baseMs: number, maxMs: number) {
  const exp = Math.min(maxMs, baseMs * 2 ** attempt);
  const jitter = Math.floor(Math.random() * Math.min(250, exp / 4));
  return exp + jitter;
}
```

The exponential part never exceeds `maxMs`. The jitter stays below the smaller of 250 ms and a quarter of that delay. With `baseMs` 300 and `maxMs` 5000, attempt 0 waits 300 ms plus under 75 ms, and attempt 2 waits 1200 ms plus under 250 ms. Because jitter is added after the cap, the total can slightly exceed `maxMs`.